An inventory script written by Sofia, a systems analyst at a shipping broker, recognizes Anthropic storage registrations by the prefix of their identifiers. One entry breaks the pattern: it looks like an Amazon bucket address.

Both forms are valid for the read-only `id` of `anthropic_beta_external_storage`, the resource in the Anthropic Terraform provider (public beta) for a bucket in the organization's own cloud account that receives inference data from Anthropic. Normally `id` is the External Storage ID, which starts with `estrg_`. Through Claude Platform on AWS, storage whose `provider_config.type` is `aws` has its bucket ARN as its ID instead:

```
arn:<partition>:s3:::<bucket_name>
```

Here `<partition>` is the partition of the bucket's region. Sofia's script should accept the `estrg_` prefix and also this ARN form when it handles AWS storage through Claude Platform on AWS.